**Honestly, we have no idea which skills, plugins or MCP servers people here are running with Claude. How do we get an inventory?**

Two Claude Compliance API integrations, aizome and Apiiro, do this kind of discovery. The API is available to Claude Enterprise plans and Claude Platform customers.

aizome discovers and inventories how Claude is used across an organization, covering users, agents, projects, skills, MCP servers and connectors, and it produces audit reports.

Apiiro draws on the Compliance API's activity feed, its stream of events, to show the AI coding agents, MCP servers, skills and plugins active across the organization. It correlates that activity with its software supply chain risk model to surface unsafe or unauthorized components.